**Q: What does the BoardWise connector for Claude do?**

BoardWise guides licensed professionals who are facing a matter before a state board. Anthropic introduced it as one of the public-service MCP connectors in its "Claude for the legal industry" release; MCP connectors link Claude to outside software and services. Anthropic lists three kinds of help that BoardWise gives. It helps the professional understand deadlines, it helps them navigate their situation, and it helps them draft structured response letters tailored to their jurisdiction. BoardWise is also one of four organizations, alongside Courtroom5, Descrybe and Free Law Project, whose free and low-cost tools Claude users can reach through MCP connectors.